`CS1024: Preprocessor directive expected` is the compile error raised when .NET file-based-app syntax appears in a `Program.cs` that is compiled through an existing `.csproj`. In a program that uses the Anthropic C# SDK for the Claude API, either of these lines triggers it:

```csharp
#!/usr/bin/env dotnet
#:package Anthropic@*
```

The first line is a shebang and the second is a package directive. Remove them and begin the file with its `using` statements; `dotnet add package Anthropic` supplies the package reference.